Seeing **Connected** in the Claude Console means that the check on a customer-managed encryption key (CMEK) passed, and seeing **Connection failed** means that it didn't and calls for CMEK troubleshooting. A Claude Platform administrator who has just added an AWS KMS key gets one of these results by finding the key in the **Encryption keys** list and clicking **Verify** beside it.